On the Claude API, toolsets in Claude Managed Agents (beta) start without server-side evaluation of their calls, so you must opt in. Pick the scope first: a full agent or MCP toolset through `default_config`, a single tool through its `configs` entry, or a custom tool through its own definition. Then set `permission_policy` there to `{"type": "auto"}`. On Amazon Bedrock, by contrast, agent and MCP toolsets sent with no policy receive `auto`, falling back to `always_ask` where it is unavailable. A one-tool entry in Python:

```python
{"name": "bash", "permission_policy": {"type": "auto"}}
```